**Create skills** is a role capability on Claude Enterprise plans. A member who has custom roles needs it in at least one of those roles to create skills or add plugins of their own, in addition to the organization-wide setting being on. To set it, go to **Organization settings > Roles**, open a role, and use its **Capabilities** tab. A role can't grant a capability that's off for the organization.